Overfitting, in eval hill-climbing of a Claude-powered app, is a change that raises the score on train cases (the ones read while iterating) and does nothing for held-out cases. The fastest way to cause it is to paste specific nouns or phrases from train cases into the prompt. A change that generalizes describes the failure behavior, meaning how the model goes wrong, and leaves out the failure content, meaning what those particular cases were about.